**Q: Frontmatter for a skill that runs as a slash command in a Claude Code plugin?**

That is a user-invoked skill, run by typing `/skill-name`. The example-plugin README in Anthropic's `claude-plugins-official` repository shows this YAML frontmatter template for its `SKILL.md`:

```yaml
---
name: skill-name
description: Short description for /help
argument-hint: <arg1> [optional-arg]
allowed-tools: [Read, Glob, Grep]
---
```

Four fields appear. `name` matches the slash command, and `description` is a brief line meant for `/help`. The `argument-hint` field sketches the command's arguments, here `<arg1> [optional-arg]`, and `allowed-tools` takes a list of tools, which in the template is `[Read, Glob, Grep]`. The file belongs in a subdirectory of the plugin's `skills/` folder.